The Compliance API acts once events have already happened, and the Claude Enterprise organization is the party that starts each exchange. The organization calls Anthropic's API and retrieves records, such as chats or activity, for audit and export. It is a retrieval tool rather than a gate, so stopping a request before it reaches the model is a job for Inference hooks instead.